Reinstalling the add-in does not wipe past conversations, and neither does moving from one Claude add-in to another. Someone who wants the locally stored chats gone from Claude for Outlook has three routes: clear all chat history in Settings, sign out of Claude in Outlook, or clear the browser's data, which empties the local store. The first two routes also remove what Claude has learned about that person's writing.